Viewport pixels are the coordinate system of Claude's browser use tool (`browser_toolset_20260801`). They are the pixel space of a full-viewport `screenshot`, with the origin at the top left of the rendered page and no surrounding desktop or window frame. Calling `zoom` leaves this frame unchanged. The `region` passed to `zoom` is expressed in full-viewport pixels, and so are any coordinates that Claude sends after it receives the zoomed image.